To avoid a period in which the wrong members can reach a feature such as Cowork, a Claude Enterprise organization needs its custom role capabilities working before the feature is switched on. That means finishing the roles, the groups, and the migration of members to the "Custom" role first. The organization-level setting comes afterward, on the feature's own page, which for Cowork is Organization settings > Cowork.